A CI job that applies Claude API resource files should update the resources made earlier, and a developer starting a session needs the agent's ID, a value like `agent_011CYm1BLqPXpQRk5khsSXrs`. Both depend on a record of what each file created. `ant apply` (`ant` CLI 1.30.0 and up) keeps that record in its lockfile, so commit `claude-lock.json` together with the files it describes.